Beatriz localizes software and uses Claude Code through Amazon Bedrock. One morning, text she is reviewing shows codes starting with `U+` in places that used to look empty. She first thinks the files were corrupted.

Those codes stand for invisible characters. Claude Code 2.1.361 (January 6, 2027) changed invisible characters to show as `U+` codes on Bedrock, Vertex AI, Foundry and gateways too. For Beatriz, that makes hidden characters in her translation strings possible to spot, which she used to check with a separate script.

If the codes get in her way, she can turn the display off with an environment variable before starting Claude Code:

```bash
export CLAUDE_CODE_SHOW_HIDDEN_CHARACTERS=0
```